**The deprecation warning on my stream type check vanished after I upgraded `anthropic` (Python) from 0.x to 1.x. That means the check is fine now, right?**

It means the opposite. In 0.x, a compatibility shim let `isinstance(x, anthropic.Stream)` and `isinstance(x, anthropic.AsyncStream)` match objects from the `client.messages.stream()` helper, and a `DeprecationWarning` came with it. Version 1.x removed the shim and the warning together. The same check now evaluates to `False` for those helper objects, so any branch guarded by it gets skipped.

Search for `isinstance` tests against `Stream` and `AsyncStream`. Wherever the value comes from `client.messages.stream()`, test for `anthropic.lib.streaming.MessageStream` or `AsyncMessageStream` instead. A check on a raw `create(stream=True)` stream can stay as it is.